`assertion_jti` and `authorization_server_issuer` are optional fields on the `mcp_server_managed_auth_token_exchanged` activity of the Claude Compliance API (GET `/v1/compliance/activities`), which reports a user's attempt to obtain an MCP server access token through enterprise managed authorization (auto-connect). `assertion_jti` is the JWT ID of the identity assertion presented to the authorization server, when one was issued, and it serves for cross-reference with the logs of the identity provider or the authorization server. `authorization_server_issuer` is the issuer identifier of the authorization server the exchange was attempted against.